Kwame's Go program builds a weather server object, registers two tools, and then reaches the end of `main()` and exits. He wants Claude for Desktop to launch the binary and talk to it, so one step is still missing.

With the Model Context Protocol (MCP) Go SDK, that step is `server.Run`, where `server` is the value returned by `mcp.NewServer`. He passes it a context and a transport, meaning the channel that carries the protocol's messages. The MCP weather tutorial for Go uses the stdio transport and closes `main()` like this:

```go
if err := server.Run(context.Background(), &mcp.StdioTransport{}); err != nil {
	log.Fatal(err)
}
```

Any error that `Run` returns is handed to `log.Fatal`. One rule comes with stdio: Kwame must never call `fmt.Println()` or `fmt.Printf()`, because writing to stdout corrupts the JSON-RPC messages and breaks the server. `log.Println()` is safe, since it defaults to stderr.